# Decision guide: choosing a source type for Claude Code's marketplace allowlist

`strictKnownMarketplaces` is the managed-only Claude Code setting that lists the plugin marketplace sources users may add and install from. Every entry has a `source` field with one of eight values: `github`, `git`, `url`, `file`, `directory`, `hostPattern`, `pathPattern`, or `skills-dir`. Most types match exactly. The two pattern types match by regex, and a `github` entry can use an owner wildcard.

| What you want to allow | Type | Required field |
| :- | :- | :- |
| One GitHub repository | `github` | `repo` |
| One repository at a git URL | `git` | `url` |
| One hosted `marketplace.json` | `url` | `url` |
| One `marketplace.json` on disk | `file` | `path`, the absolute path to that file |
| One marketplace folder on disk | `directory` | `path`, the absolute path to a directory containing `.claude-plugin/marketplace.json` |
| Everything on an internal server | `hostPattern` | `hostPattern` |
| Many filesystem marketplaces | `pathPattern` | `pathPattern` |
| `@skills-dir` plugins | `skills-dir` | None |

For `github` and `git`, two optional fields narrow the entry: `ref` names a branch, tag, or commit SHA, and `path` gives the marketplace file's location in the repository.

Choose `hostPattern` when an internal GitHub Enterprise or GitLab server holds more repositories than you want to list. Its regex can match anywhere in the host, so wrap it in `^` and `$`. Choose `pathPattern` for `file` and `directory` sources. It also matches anywhere in the path, so begin with `^` to fix a prefix.

```json
{
  "strictKnownMarketplaces": [
    { "source": "git", "url": "https://gitlab.example.com/tools/plugins.git", "ref": "production" },
    { "source": "hostPattern", "hostPattern": "^github\\.example\\.com$" },
    { "source": "pathPattern", "pathPattern": "^/opt/approved/" }
  ]
}
```